**I've been logging every `auto` denial as "dangerous command." Then I saw `deny` with `indeterminate`. What does that mean?**

Not every denial is a risk verdict. Under the `auto` permission policy in Claude Managed Agents (beta), where the server evaluates each tool call, read the outcome together with the `reason_code` in the event's `evaluation` object:

| Outcome | `reason_code` | Meaning |
| --- | --- | --- |
| `ask` | `indeterminate` | The server reached no determination and paused the call for your approval. |
| `deny` | `high_risk` | The server evaluated the call as high-risk and denied it. |
| `deny` | `indeterminate` | The server denied the call without making a determination. |

Your case is the last row. It occurs, for example, when the organization has run out of credits or is at a spend limit, so log it separately from `high_risk`.